**`forceLoginGatewayUrl` in Claude Code managed settings**

`forceLoginGatewayUrl` is a required managed settings key for Claude Code on Claude for Government (early access). It holds the gateway address that the **Cloud gateway** sign-in screen connects to, and that address contains no credentials.

```json
"forceLoginGatewayUrl": "https://<claude-for-government-host>/gateway-api"
```

Replace `<claude-for-government-host>` with the domain name used to access Claude for Government, which is the host in the Claude Desktop `bootstrapUrl`. An agency that reaches Claude for Government on a hostname of its own asks its Anthropic representative which address to use.